Being specific is a prompting tip for Claude's Databricks integration, which lets Claude analyze an organization's internal data through Unity Catalog. The advice is to state what data is wanted. "Analyze customers" leaves the request open, while a prompt that begins "Show me our top 20 customers by…" names the records, gives a count and leads into the measure to rank them by. A user working with the Databricks connectors should prefer the second form.